`credential_set`, `credential_rotated` and `credential_cleared` are `action` values of the `mcp_directory_server_updated` activity, which the Claude Compliance API (`GET /v1/compliance/activities`) uses for changes to an organization's MCP directory listing. In order, they mean that a sign-in credential was stored for the listing, a stored credential was replaced, and a stored credential was removed. The meanings are looser when it isn't known what was stored before. Then `credential_set` can also mean a client ID that was already there, `credential_rotated` a credential stored for the first time, and `credential_cleared` a removal of something that wasn't there.